A site reliability engineer is asked by his director how his on-call improvements tie to company results. He also cannot recall where his recent reports to stakeholders stand.

Two scopes of the Find Your Great connector answer these questions. The connector, listed on the Claude marketplace, gives Claude read-only access to a person's Find Your Great work record, split into scopes, which are data categories the user grants on the consent screen. The Impact Updates scope covers stakeholder updates about the user's work and the status of those updates. The Team scope covers members, teams, and how work connects to business outcomes. The engineer grants Impact Updates for the status question and Team for the director's question. According to the listing, every tool is still scoped to the account that authorized the connection.